A user-research tool has Claude Opus 5.6 post interview findings to a project board through a tool call. Each bullet states a finding and ends with a participant's quote. On the board, the quotes float loose between bullets, and designers can't tell which finding each one supports.

When a bullet ends with a quote or a code block, Claude Opus 5.6 can leave that block unindented, which splits the list. In Anthropic's testing, this was most common when the model wrote messages through a tool, which matches this setup. One system prompt line addresses it:

```text
When a quote or code block belongs to a bullet, indent it under that bullet so the list stays one list.
```

The lists stopped splitting with this text in Anthropic's testing. Apply it to new conversations only, since editing a system prompt mid-conversation can return a 400 error.